**If a product hasn't sold at all, I'm guessing restock leaves it off the reorder. Right?**

That's right. The `restock` skill in Anthropic's Small Business plugin carries over a rule from `inventory-planner`, the skill that decides what to buy: zero-velocity items, meaning items with no sales, are never reorder candidates. They come through on the slow-mover list instead, shown with the cash that is tied up in them. The skill puts the reasoning in one line: "No sales means stop buying, not buy more." Flagging that idle money is meant to get dead stock cleared instead of ordered again.